**I assumed Claude's memory tool was only good for recalling the exact same bug. Does the cookbook show it handling something different in a new chat?**

It does. The Claude Cookbook "Memory & context management with Claude Sonnet 4.6" (published May 22, 2025) starts Session 2 as a fresh conversation with the system prompt "You are a code reviewer." Through the memory tool, which stores files under `/memories` across conversations, the model read its notes from an earlier review of a multi-threaded web scraper. It then reviewed an async Python API client and fixed it by removing shared mutable state. The original class accumulated data in the instance variables `self.responses` and `self.error_count` during concurrent requests. In the corrected version, `fetch_all()` returns all results directly to the caller.